**Beginner question: is there some "add tool" option for a session that already exists, or how do people do this?**

People use a read, modify, write sequence. In Claude Managed Agents, `sessions.update()` replaces the `tools` array in full, so sending only the new tool would make it the session's whole tool list. To append one tool:

1. `GET` the session to read its current tools array.
2. Add the new tool to that array, leaving the existing entries and their settings intact.
3. `POST` the complete array back.

The session must be `idle` when you update it, so interrupt it first if it is running. Keep the toolset's `default_config` and `configs` and each custom tool's `permission_policy`; otherwise the policy reverts to `always_allow` and the web tools come back on.